# The MCP Enterprise Interest Group: What It Is and What It Produces

The Enterprise Interest Group (Enterprise IG) is a Model Context Protocol (MCP) community group that identifies and documents the requirements gaps enterprises meet when they deploy MCP in production. Its initial charter was filed on 2026-04-13. Two facilitators lead it, each for a term of 6 months: Raghu Chandra, who is independent, and Yannj_Fr of MCPApps Builders.

The group type determines what the Enterprise IG can do. It is an Interest Group, so it has no binding deliverables. What it produces are use cases, problem statements, and functional and non-functional requirements, and all of these are non-binding. They give the groups that do specification work a description of what enterprise practitioners need.

Authorship of the specification lies elsewhere. The Enterprise IG neither writes nor owns SEPs, the proposals that carry concrete changes to the MCP specification. Those changes are driven through the appropriate Working Groups, and the Enterprise IG contributes to them by supplying problem statements, use cases and recommendations.

A second boundary concerns vendors. Solutions that are specific to one product or one vendor are outside the group's scope. Discussion has to stay vendor-neutral and centered on patterns at the protocol level. An engineer who describes how authorization is lost as MCP traffic crosses a proxy is contributing a protocol-level problem, whereas a presentation on how one company's proxy product solves it does not belong in the group.